Looking for an Azure-hosted version of a Claude model in Microsoft Foundry and finding none is normal for part of the catalog, because some models run only on Anthropic infrastructure. Among them are three Opus 4 releases, one Sonnet and all three Fable models: Claude Opus 4.7 (`claude-opus-4-7`), Opus 4.6 (`claude-opus-4-6`), Opus 4.5 (`claude-opus-4-5`, deprecated), Sonnet 4.6 (`claude-sonnet-4-6`), Fable 5.2 (`claude-fable-5-2`), Fable 5.1 (`claude-fable-5-1`) and Fable 5 (`claude-fable-5`). Deploy any of them with the Hosted on Anthropic option.